The `Sponsor` header in a Model Context Protocol (MCP) Specification Enhancement Proposal (SEP) names the Maintainer or Core Maintainer who acts on behalf of the sponsoring group. Its value takes forms such as these:

```
Name (@handle), on behalf of the Transports Working Group
Name (@handle), on behalf of the Core Maintainers
```

For a working group, a qualified WG Lead (working group lead) may fill the role. For the Core Maintainers, the designated Core Maintainer fills it.